Which kind of Zoom app a project needs for realtime media depends on where the media comes from. Meetings and webinars take a General App, Video SDK takes a Video SDK App, and Zoom Contact Center Voice takes an approved Contact Center / RTMS integration. Beyond the app, three technical pieces must be ready: a webhook endpoint, a server for WebSocket connections, and Node.js at version 20.3.0 or newer (24 LTS is the recommended release). These are the prerequisites for Zoom Realtime Media Streams (RTMS) given in the quickstart of the partner-built Zoom plugin for Claude, in Anthropic's knowledge-work-plugins repository.